"Remove the session organization's keys" names a follow-up task for `limited` cloud sandboxes in Claude Managed Agents, a beta feature. The session organization is whichever organization runs the session, and its keys are untouched by the six main migration steps. The follow-up has two parts. Any Claude API call that sandbox code still makes with one of these keys gets moved out of the sandbox, and the key itself is removed as well. While such a call remains in sandbox code, the agent's tool settings, approvals and budget do not apply to it.